"Where does my code go?" is likely to be the first reply when a company announces a new coding tool. The short answer has three parts: the program itself executes on the developer's computer, the context it needs for inference travels to Anthropic's API without passing through third-party servers, and under the Enterprise plan neither code nor prompts feed into model training. That is how Claude Code, Anthropic's AI coding agent, handles a team's code.